A mistyped profile name has different results depending on the Claude API SDK and its version. TypeScript SDK releases earlier than 1.0 and PHP SDK releases earlier than 1.0 pass over the nonexistent profile. Current SDKs treat it as an error and don't move on to another credential. The setting in question is `ANTHROPIC_PROFILE`, the environment variable that selects a saved login profile by name.